**Which MCP timeout to change: connection or tool call**

Two separate waits can be tuned when a Claude Agent SDK agent uses Model Context Protocol (MCP) servers. If the server is slow to connect, the setting to raise is `MCP_TIMEOUT`. If the server is connected and a tool call needs a different time limit, there are two routes. For a single SDK MCP server in TypeScript, give `createSdkMcpServer()` a `timeout`. Otherwise, set the environment variable `MCP_TOOL_TIMEOUT`.